Two jobs sit behind a home-brewing assistant: reading a recipe from the app's own storage, and looking up hop harvest news online. The developer has written a handler for the first and is about to write one for the second.

That second handler isn't needed if the lookup uses a server tool in the Claude API, such as web search. Claude runs a server tool internally and works the results directly into its response, with no additional user interaction.

The recipe lookup is a client tool, which works differently. The response has a `stop_reason` of `tool_use` and a `tool_use` block, the app's code runs the function, and the app sends back a `tool_result` block. When one response holds both a client call and a `server_tool_use` block with no result block, the server tool's result arrives in a later response.